**Q: I'm building a dropdown of Claude models grouped by family. My plan is to run a regex over the model ID looking for "opus" and so on. Any problem?**

Skip the regex. Every model returned by Claude's Models API has a `line` field naming the model line it belongs to, and you should read that field rather than infer the line from `id`. Claude Opus 4.5 and Claude Opus 4.6, for instance, both report `opus`, so they land in the same group of your picker.

Handle two cases. A model that belongs to no line has `line` set to `null`. Also, Anthropic might add lines, so your code shouldn't treat the set of values as fixed.